**I attach a GitHub MCP server through the MCP connector. Is deferring its tools worth it, and is there a catch?**

In Anthropic's test it saved money. On a 20-issue triage job on Claude Sonnet 5 with a public GitHub MCP server attached through the MCP connector, deferring the server's toolset cut the cost per run by 20%, from $0.70 to $0.56. Accuracy matched: the three runs in each arm answered 17, 16, and 16 issues correctly.

The catch is that tool use changed. Those requests included no tool search tool, and with the toolset deferred no run called any of the server's tools. With it loaded, each run called `issue_read` 3 or 4 times. If your job depends on the server's tools, confirm they still get called.